Priya runs operations for a small logistics firm and wants a reminder to appear in her team's Zoom chat every morning without anyone typing it. Before building anything, she has to decide whom the message should come from.

The Zoom plugin, a partner-built Claude plugin in Anthropic's knowledge-work-plugins GitHub repository, addresses this choice in the scheduled alerts example of its team-chat skill. That example describes two common approaches to sending scheduled alerts in Zoom Team Chat. The first uses the Team Chat API, which sends as a user. The second uses the Chatbot API, which sends as a bot.

Both approaches begin when a cron job, a task run on a timer, triggers. If Priya wants the reminder to come from a user, she builds on the Team Chat API. If she prefers a bot as the sender, she picks the Chatbot API.